**Debugging a service I didn't write. A captured request goes to `aiplatform.googleapis.com`, and a colleague insists that's the Anthropic-run offering because it's a Google domain. Who's right?**

Your colleague is mistaken. Both Claude offerings on Google Cloud can show a `googleapis.com` host, so look at the rest of the name:

- `claude.googleapis.com` means Claude Models on Google Cloud (Anthropic managed), the Claude API that Anthropic operates.
- Any host containing `aiplatform`, with `aiplatform.googleapis.com` as one example, means Vertex AI, which Google operates. Claude there is called Claude Models on Google Cloud (Google managed).

Your service is therefore talking to Vertex AI. Keep that in mind while debugging, because Vertex AI has its own endpoints, request format and feature set.